# Bootstrap-delivered values for Google Cloud's Agent Platform in Claude Desktop on 3P

Claude Desktop on 3P is Claude Desktop deployed with a third-party inference provider, such as Google Cloud's Agent Platform (formerly Vertex AI). Its configuration keys can arrive from an MDM profile, the local configuration file, the Enterprise Admin Console or a bootstrap server. Two labels, consent required and origin-pinned, restrict only the bootstrap route.

Two string keys, both available since 1.2581.0, describe where inference goes. `inferenceVertexRegion` names the GCP region in which your Vertex AI Claude models are deployed. `inferenceVertexBaseUrl` holds a Private Service Connect endpoint, for organizations that use one.

**Consent required.** A bootstrap-delivered value for one of these keys takes effect only after the user approves it:

- `inferenceVertexBaseUrl`
- `inferenceVertexOAuthClientId`
- `inferenceVertexWorkforceAudience`
- `inferenceVertexWorkforceUserProject`
- `inferenceVertexWorkforceOidc`

Approval is not needed when machine-scoped device management set the bootstrap server's address, and the `trustBootstrapDelivery` key overrides the default. Values from an MDM profile, the local configuration file or the Enterprise Admin Console apply without approval.

**Origin-pinned.** `inferenceVertexBaseUrl` carries a second limit. When a bootstrap server supplies this URL, its origin has to match that of `bootstrapUrl`; otherwise Claude Desktop drops it. Setting `bootstrapOidc` lifts the limit, and it never applies to a value from an MDM profile, the local configuration file or the Enterprise Admin Console.

The two Google OAuth client keys are labeled differently from each other. `inferenceVertexOAuthClientId`, the Desktop-app OAuth client ID that turns on Sign in with Google in place of a credentials file, is on the consent list. Its companion `inferenceVertexOAuthClientSecret` is not labeled that way, and since Google does not regard a Desktop-app client's secret as confidential, the Admin Console can set it.